Four alerting questions come up when running your own workers for Claude Managed Agents (beta). Whether workers are alive is answered by `workers_polling`. How long the oldest item has been sitting comes from `oldest_queued_at`. A worker that stalled after claiming an item shows in `pending`. Backlog size, which also guides how far to scale the fleet, is `depth`. All four arrive together in the `work_queue_stats` object returned by `GET /v1/environments/{environment_id}/work/stats`.